When the response to a refused Claude request calls for custom logic, the developer can code the switch to another model by hand. Two duties follow from that choice. All of the retry code has to be written in the app, and the app has to redeem fallback credit so that it isn't charged for a second cache write. In the Claude API's list of fallback approaches, this option is called your own retry.